Late on a Sunday, a middle school teacher types a short request for a lesson on ancient Rome and gives no other detail. What will she be asked before anything is drafted? The `k12-lesson-plan-creation` skill for Claude for Teachers tells Claude to ask for missing inputs before generating a social studies lesson.

The inputs are the grade band (K–2, 3–5, 6–8 or 9–12), the topic or era, and the state. Two more are optional: a compelling question, meaning a contestable, civically resonant question that could anchor a multi-day unit, and a specific standard or focus skill such as "causation" or "sourcing". Claude drafts the question if she has none. The state is required because social studies standards are state-specific, so Claude is to ask for it whenever it is neither named nor inferrable.